A quality lead under deadline cannot find any flatness tolerance for a rejected cover and asks Claude to fill in a typical figure so the paperwork can close. The ncr-writeup skill in Anthropic's Claude for Manufacturing plugin tells Claude never to invent a requirement. When none can be found, Claude sets one field, leaves another null, and flags the nonconformance report (NCR) as blocking:

```
requirement_not_locatable: true
requirement_cited: null
```

The skill cites the plugin's shared file `absent-is-not-zero.md` for the reason. A plausible-looking tolerance that nobody can trace is worse than an admitted gap, because it will be believed and then defended to a customer. The quality lead gets a blocked NCR that admits the flatness requirement was not found.